**Q: Our Slack workspace has more people in it than our Claude organization does. Can we decide who gets to use @Claude?**

Yes. Claude Tag, the Slack integration in beta on Team and Enterprise plans, has a setting called Member Access under **Organization settings > Claude Tag**. It offers three modes:

- Open to anyone in the Slack workspace.
- Open to any member of your Claude organization.
- Only members whose role allows it.

The second mode fits if you want to limit use to people in your Claude organization. The third is role-based access, which is available on the Claude Enterprise plan. Whichever mode you choose governs both channel mentions and direct messages to @Claude.